**Form design brief: a "spending limit" input for a PHP admin tool**

Operators of our internal tool start Claude Managed Agents sessions (beta, header `managed-agents-2026-04-01`) through the PHP SDK. They want to type a dollar figure and have it become the session's budget, the platform's hard spend cap.

**Input and conversion.** Operators type dollars, but the API expects whole US cents in a string. The form converts before sending:

| Operator types | `amount` sent |
|---|---|
| 25 | `"2500"` |
| 1.25 | `"125"` |
| 0.50 | `"50"` |

Passing `"25.00"` straight through fails, since decimal forms are rejected. The form also strips leading zeros and refuses zero, because the amount has to be above zero. The value stays a string all the way to the request; the API uses a string so that the cap is never subject to float rounding.

**Fixed fields.** The form needs no type selector and no currency dropdown. `type` is always `"limit"`, and `currency`, an uppercase ISO-4217 code, supports only `USD`. The cap field that Python calls `max_list_cost` is `maxListCost` in PHP, as it is in Java. C# and Go use `MaxListCost`.

**Reuse.** The same input can serve the deployment screen. A Managed Agents deployment accepts the same budget and applies it to each session it starts, so the label there reads "limit per session".

**Help text.** "This limit is measured in list cost: everything the session consumes, priced continuously at public list rates. It ignores contracted prices. If our organization has negotiated discounts, the billed amount might be less than the limit."